An OAuth token endpoint may want more than a grant type and an assertion, yet those two items are all that a self-hosted Claude Managed Agents server sends by default under the `oauth_exchange` supplier for short-lived gateway tokens. Four optional fields extend the request: `client_id`, `scope`, `params`, and `auth`, each added to the `exchange` block. For an endpoint whose needs go beyond those four, move the work into the HTTP callback that you built. Let it obtain the access token and put it in the reply's `assertion` field for the server to pass to the model gateway. That setup omits `exchange` altogether.